**Which event tells me a workflow run is really over?**

*Short version: when can I stop tracking a run in Claude Managed Agents, and where is the outcome?*

Stop at `workflow_run.status_ended`. In Claude Managed Agents (beta), it's always the last of the `workflow_run.*` events for a given workflow run, which is one execution of a program the agent wrote to run many agents. No further `workflow_run.*` event for that run follows it.

The outcome is in the event's `result` field (`Result` in C# and Go), which says how the run ended. Values include `{"type": "completed"}`, `{"type": "stopped"}`, and an error result:

```json
{"type": "error", "error": {"type": "timeout_error", "message": "..."}}
```